**An empty feed doesn't mean nobody read the data**

The absence of entries in Claude Enterprise's Activity Feed says little about who viewed plugins or connectors through the Admin API. Connectors API reads (beta, not offered with HIPAA readiness enabled) never record activity, and Plugins API reads are recordable in a single case. That case is fetching a plugin's files when the plugin comes from a member's personal marketplace. The event name to search the feed for is `claude_plugin_archive_accessed`.